The customer-inquiry-intake skill of the Claude for Manufacturing plugin covers the case of a request for quotation (RFQ) delivered as a spreadsheet, with 40 line items and no drawings in its example. The column headers in such a file are the customer's own. The skill gives Claude two instructions for it: extract what is there, and do not invent drawings that did not arrive.